**A session that pauses right after updating Claude Desktop**

To avoid running a much older Claude Code that was left on the computer, a session opened after an app update holds until the Claude Code download is done. In a third-party deployment this wait applies to Code sessions only, and a download that takes too long still lets an older copy start. Claude Desktop introduced the wait in v6.6395.0, released on 2026-11-17.